`chat_cowork_unified_metrics.chat.distinct_files_uploaded_count` is a number-or-null field in List User Activity (`GET /v1/organizations/analytics/users`), an endpoint for Claude Enterprise organizations that requires the `read:analytics` scope. It counts distinct files linked to the user while Chat and Cowork unified (Cowork's features inside claude.ai chat) was on. Examples are files the user uploads and images that Claude's tools return while it works. In contrast to `chat_metrics.distinct_files_uploaded_count`, it often includes files Claude delivers to the user in Chat. Long text pasted into Chat usually counts as one file.